**Questions and answers about the Aiwyn Tax plugin and its tools**

**Are Aiwyn Tax and Column Tax different plugins?**
They are the same plugin. Column Tax is the former name, and Aiwyn Tax is the name that the Claude marketplace listing now uses.

**Which taxes does it cover?**
It estimates federal taxes and state taxes, using Aiwyn's tax engine.

**What record does the engine have?**
The marketplace listing says that the engine has "filed over 1 million returns". This figure is the listing's own claim, and it refers to Aiwyn's tax engine.

**How many tools come with the plugin?**
There are nine, and their names fall into three patterns.

| Name pattern | Count | Tools |
|---|---|---|
| Begins with `tax_` | 5 | `tax_years`, `tax_jurisdictions`, `tax_namespace_schema`, `tax_namespaces`, `tax_simple_return` |
| Ends with `_tax` | 2 | `check_tax`, `calculate_tax` |
| Begins with `generate_` | 2 | `generate_tax_pdf_tool`, `generate_uuid_v5` |

**Which tool names are easy to confuse?**
The pair `tax_namespaces` and `tax_namespace_schema` are separate tools; the first name is plural, while the second is singular and ends in `_schema`. The name `generate_tax_pdf_tool` is the only one of the nine that ends in `_tool`, and `generate_uuid_v5` is the only one that does not contain the word "tax".